Pelanor's Agent Composer, a feature for setting up custom cloud cost monitoring from plain-English descriptions, was planned to split its work between two kinds of Claude model. According to Anthropic's case study, Agent Composer would use Claude Opus for complex workflow creation and then rely on faster models like Haiku for real-time execution. The case study said the feature would launch in August.